A combined count of input plus output tokens remaining is what one set of Claude API response headers returns when workspace limits don't apply. The same set changes with circumstances, because it always reflects the most restrictive limit currently in effect, and an exceeded workspace per-minute token limit is one example. The maximum is in `anthropic-ratelimit-tokens-limit`, the remaining count (to the nearest thousand) is in `anthropic-ratelimit-tokens-remaining`, and the RFC 3339 time of full replenishment is in `anthropic-ratelimit-tokens-reset`.